Lineage and the transformation graph form one of the sources of truth in Anthropic's analytics stack, used when the semantic layer of defined metrics doesn't cover a question. Together with table ranking, which is based on number of references, lineage lets the agent reason about which upstream models feed a concept, which are deprecated and which share grain. The agent then knows which governed model to aggregate from. Anthropic's data team, in its June 3, 2026 article, also calls lineage the backbone of the freshness and provenance signals surfaced in online validation.